A platform administrator looks after credentials for several engineering teams. He wants a script to tell him when each one runs out, so that he does not have to open a web page and read a table by hand.

For Claude API keys, the value he needs is available through the Admin API. To check a key's expiration by API, he reads the `expires_at` field there. An expiration is the end date that the key's creator chooses in the Claude Console, as a preset, a custom duration, or Never.

A programmatic check is useful to him because of how warnings work. Anthropic sends its warning email to the key's creator, who may be someone on another team, and keys with a lifetime shorter than 7 days expire with no warning email. His script can read `expires_at` to see a key's expiration for itself.